`user.custom_tool_result` is the event with which a self-hosted sandbox worker answers an `agent.custom_tool_use` event in Claude Managed Agents (beta). For a worker that wraps an MCP server as custom tools, the event carries the server's response to the forwarded call. If the MCP server reports a tool error for that call, the worker posts an error tool result. The failure is thereby visible to the model, which can react to it.